**Review: proposed keyboard changes for a team's Claude Code setup**

A teammate proposed four changes for machines running Claude Code v2.1.261 or later. The review comments follow.

**1. Set `keybindingFlavor` to get readline word boundaries.** Drop this. The readline conventions for word editing apply in v2.1.261 and later. The setting turned them on in earlier versions, and it is now deprecated and has no effect.

**2. Remap the word shortcuts such as `Alt+B`, `Alt+F` and `Alt+D` in the keybindings configuration file.** This can't be done. The file has no actions for these shortcuts.

**3. Change the keys that close the transcript viewer.** Approved. The viewer is toggled with `Ctrl+O`, and `q`, `Ctrl+C` and `Esc` exit it. All three exit keys can be rebound via `transcript:exit`.

**4. Move the viewer's show-all toggle off `Ctrl+E`.** Approved with a caveat. The action to rebind is `transcript:toggleShowAll`, but the toggle is available only in the classic renderer. Teammates on fullscreen rendering don't have it. Each person can check the active renderer by running `/tui` with no argument.

**Suggestion for fullscreen users.** Two viewer keys that require fullscreen rendering help with reading a whole conversation. Pressing `v` writes the conversation to a temporary file and opens it in `$VISUAL` or `$EDITOR`. Pressing `[` writes the full conversation to the terminal's native scrollback, where `Cmd+F`, tmux copy mode and other native tools can search it.